For precise results in a slide deck made from Claude, one route is to have variables filled in from the user's own data. The other route starts from a description: whatever the user describes gets created in the style of their template. Both methods are claimed by the marketplace listing for the Pitch plugin, which presents them as alternative ways to build a deck.